Previewing local video or audio, listing media devices and loading SDK assets in advance are all handled at module level in the Zoom Video SDK for Web, on `ZoomVideo` itself. Preview tracks come from `createLocalVideoTrack` and `createLocalAudioTrack`, each accepting an optional `id`. The device list arrives as a promise of `MediaDeviceInfo[]` from `getDevices`, which takes an optional `skip`. Preloading uses `preloadDependentAssets` with an optional `path`. The Zoom plugin's reference lists these signatures:

```
createLocalVideoTrack(id?)     -> LocalVideoTrack
createLocalAudioTrack(id?)     -> LocalAudioTrack
getDevices(skip?)              -> Promise<MediaDeviceInfo[]>
preloadDependentAssets(path?)  -> void
```